When a delivery could not land until after the season is over, the right order is none. The item instead goes onto next season's watch list with a decide-by date attached, and the owner is told plainly why nothing was ordered. A short tail of a few days beyond the end date is a different matter: it is acceptable at the owner's request, as long as it is stated and not slipped in. Both rules are given to Claude by inventory-planner, a skill in Anthropic's Small Business plugin.